Two models with different input prices can charge the same amount for cached tokens. Claude Fable 5.2 at $8 per million input tokens and Claude Opus 5.6 at $4 both come to $0.20 per million, because the prompt cache read rate is 2.5% of base input for the first and 5% for the second. Claude Mythos 5.2, Claude Fable 5.1, and Claude Mythos 5.1 also use 2.5%. Claude Opus 5.5, Claude Sonnet 5.6, and Claude Sonnet 5.5 also use 5%. Remaining models use 10%.